An executive summary is what the user finally receives in the expected flow of the Chief of Staff Agent in Anthropic's claude-cookbooks repository. Several steps come before it. The Chief of Staff first has to receive the subagent results, and it then saves the report to disk. An entry in an audit trail follows the write. The Chief of Staff does not perform that logging step itself; it triggers a separate participant, labeled "Post-Write Hook" in the sequence diagram, which does the logging.